How much network access should a Terraform-managed Claude Managed Agents environment start with? Begin with limited networking and no extras, then add `allowed_hosts`, `allow_package_managers` or `allow_mcp_servers` only once the job turns out to require one. In the Anthropic provider, which is in beta, that starting point is a single line of nested keys ending in an empty object:

```hcl
config = { cloud = { networking = { limited = {} } } }
```

The line belongs in an `anthropic_beta_environment` resource, alongside its `name`.